Setting up a second time after deleting a lockfile can leave two sets of Claude Managed Agents resources, since `ant apply` would create new ones even though the earlier ones still exist. The old set should be archived in the Console. This situation arises in the Sentry autofix quickstart (`managed-agents/sentry-autofix`) when startup reports that `claude-lock.json` is missing or has no agent. That report has two causes, a deleted lockfile or a directory where `./agents/setup.sh` never ran, and running that script resolves both.